**What JSON does the Claude API return for a bad beta name?**

*I call the Claude API over raw HTTP and I'm writing a parser for failures. Which fields come back when the `anthropic-beta` value is invalid, and is the request ID nested in the error?*

The request ID is at the top level. The `400` body has three top-level fields: `type`, set to `"error"`; an `error` object; and `request_id`. Inside `error` are a second `type`, here `invalid_request_error`, and a `message`:

```json
{
  "type": "error",
  "error": {
    "type": "invalid_request_error",
    "message": "Unexpected value(s) `invalid-beta-name` for the `anthropic-beta` header. Please consult our documentation at platform.claude.com/docs or try again without the header."
  },
  "request_id": "req_011CcnGfC9fELffo2EALu4Wd"
}
```

Keep the two `type` fields apart in your parser: the outer one says the body is an error, while `error.type` holds the category.